**The `description` field in SKILL.md**

`description` is one of the two YAML frontmatter fields in a skill's SKILL.md file, alongside `name`. According to the skill-creator skill in Anthropic's financial-services repository, it is the primary triggering mechanism for a skill and helps Claude understand when to use that skill. For that reason it should include both what the skill does and the specific triggers or contexts for when to use it.